A learner who wants to know which of Delegation, Description, Discernment, and Diligence (the 4Ds) they grasp well, and which need more development, can ask Claude to judge from their conversation. Claude can also analyze a finished course exercise with them, discuss how the four competencies apply to a job or degree program, or explore how the AI Fluency Framework might change, and what new competencies might matter, as AI capabilities advance. These uses are the suggested conversation starters in the conclusion of Claude Academy's course "AI Fluency: Framework and Foundations".